**`e.props.bodyColumns` and `e.props.scroll.bodyRows` in Claude Code mods**

`e.props.bodyColumns` is the width that a Claude Code mod's `ui.render` hook should draw to when fitting its element tree to a `Pane` render site or the band. `e.props.scroll.bodyRows` gives the height for a `Pane` beside the transcript, where `e.props.placement` is `'dock'`: it is the number of rows the pane has for your tree. If the tree is taller than the pane, it scrolls as a whole.